**Keeping `speed: "fast"` on my managed agent**

*Claude Fable 5.2 supports fast mode, so I can leave `speed: "fast"` in my Claude Managed Agents config when I upgrade, yes?*

Remove it. Fast mode support for Claude Fable 5.2 and Claude Mythos 5.2 applies to Messages API requests, and only on the platforms listed for each model. A Claude Managed Agents agent is handled differently: if its `model` object sets `speed: "fast"`, delete that setting when you move the agent to `claude-fable-5-2` or `claude-mythos-5-2`. Your direct Messages API calls can use fast mode where the platform offers it for that model. Priority Tier is not an option either way, because neither model is supported on it.